`ant apply` is the command that syncs version-controlled definition files for Claude Managed Agents (beta). Keeping agents and environments in such files and syncing them with this command is the recommended way to define them. When they have to be created from code, for example through `client.Beta.Agents.Create` and `client.Beta.Environments.Create` in the C# SDK, make those calls in a setup step and store the IDs that come back.